# How Claude Managed Agents divides the work

Claude Managed Agents, a beta feature of Claude Platform enabled by the `managed-agents-2026-04-01` beta header, runs an agent in two places. The agent loop runs on Anthropic's orchestration layer. The agent's tools execute in a container: bash commands, file operations and code all run there. Managed Agents provisions one such container for each session, and it serves as the agent's workspace.

Two API objects structure the developer's side. An **Agent** is a persisted configuration that holds the model, the system prompt, the tools, the MCP servers and the skills. A **Session** references an agent and is where the interaction happens. Traffic on a session goes both ways: events stream out to the developer's application, and the application sends user messages and tool results in.

The two objects are created at different rates, and the order is mandatory:

| Object | Call | How often |
|---|---|---|
| Agent | `POST /v1/agents` | Once |
| Session | `POST /v1/sessions` | Every run |

Every session points at a `/v1/agents` object that already exists. An application therefore creates its agent a single time, keeps the ID, and supplies it whenever a new run begins.

Versioning is the reason that the configuration lives in its own object. Each update that alters an agent produces a new version, and a version is immutable once it exists. A session is pinned to one version at the moment it is created. If the agent's system prompt is revised while a session is running, the revision becomes a new version, and the running session continues on the version it started with.